Daniel is a blind backend developer. When he runs Claude Code, his screen reader spends time announcing box-drawing characters and moving indicators instead of Claude's answer.

The `--ax-screen-reader` flag, available in Claude Code v2.1.181 or later, renders output as flat text with no decorative borders or animations:

```bash
claude --ax-screen-reader
```

The flag takes precedence over both `CLAUDE_AX_SCREEN_READER` and the `axScreenReader` setting, so it wins whatever those are set to. It also forces the classic renderer, which means the `tui` setting has no effect while the flag is on. Daniel should know about one exception: when he attaches to a background session, that session still renders fullscreen.